Reconstructing what a particular witness knew at a given time, and preparing that witness, calls for a timeline limited to the events that involved them. An event qualifies if the named person sent the communication, received it, attended the meeting, or was its subject. A timeline filtered this way is the witness-specific variant, available on request from `/chronology`, the skill for building case timelines in the litigation-legal plugin of Anthropic's claude-for-legal repository.